# Questions and Answers: Inputs and Inference in grow-pipeline

These questions concern `grow-pipeline`, the skill in Anthropic's Small Business plugin that researches a market, ranks prospects, writes outreach and logs it.

**Which tools feed a run?**
The full path is Apollo (or Clay) together with HubSpot, and a Gmail or Microsoft 365 connector adds sending. A run without any connector still counts as a real one. It takes web research and an uploaded customer CSV, returns a ranked list and drafts that the owner sends by hand, and keeps its log in a spreadsheet.

**What does the market research cover?**
Step 1 scans public sources such as competitor sites and pricing, ad and social activity, job postings and press, and it adds the competitor watchlist if there is one. With HubSpot connected it also uses win-loss data, which is not public and which the skill rates as the sharpest signal available. The research runs inline and stays scoped to targeting rather than growing into a full weekly brief.

**How is a guess told apart from an observation?**
The read reports market changes, the competitors seen in lost deals, and where demand is heading, and it always labels observed facts and inferences separately.

**What is the ideal customer profile based on?**
The `lead-finder` skill derives it from the customers who actually pay, drawn from QuickBooks, HubSpot or a CSV, plus the market read. It then returns 40 to 60 ranked companies, each with a named person, a reason to call and a fit-signal-reachability score. Inferred contacts are marked.

**Why does that marking matter later?**
Prospects with an inferred rather than verified email address are flagged and approved as a separate group. According to the skill, bounces at volume damage the owner's sending domain for months, and real customer mail suffers from that damage.